In a test suite, the question is how to redirect `httpx` to its fork `httpx2` ahead of everything else that pytest loads. For `anthropic` Python SDK 1.x, `respx` and `pytest-httpx` only see the SDK's requests when the redirect happens before they and the test modules are imported. The answer is a two-statement module loaded as an early plugin, for example `tests/_alias_httpx.py`, named with `-p` in `pyproject.toml`.

```toml
[tool.pytest.ini_options]
addopts = "-p tests._alias_httpx"
pythonpath = ["."]
```

```python
# tests/_alias_httpx.py
import httpx2

httpx2.alias_httpx()
```